The `order_by=updated_at` parameter on the Compliance API's remote session list brings an additional, lower rate limit into play. A request using that order which gets past the parent organization's shared limit is also counted against the lower one. Its `anthropic-ratelimit-requests-*` headers describe whichever of those two limits refused the request or, failing that, the one with fewer requests left.